Monday's to-do list for Lucía, a bioinformatician at a core facility, holds a single standard sample, one multiplexed experiment, a stack of twelve more samples from another group, and a researcher asking whether last week's run looked healthy. The 10x Genomics extension in the Claude Desktop App covers each item, because they match its common use cases. She can ask Claude to set up a Cell Ranger count analysis, or a Cell Ranger multi analysis with multiplexing. The twelve samples call for batch processing of multiple samples. While jobs run, she monitors them in conversation and downloads the results. For the researcher's question, she asks Claude to interpret the QC (quality control) metrics and results. The extension needs her 10x Cloud Analysis account.